"Is anything actually getting through?" asks the on-call engineer for a home-repair quoting app, minutes after a colleague registered their monitoring service as a telemetry destination, the endpoint that receives the Claude API's OpenTelemetry spans.

Three steps answer the question:

1. Generate activity in a workspace that the destination covers. A Messages API request from playground in the Claude Console works, as does one from the application or a new Managed Agents session.
2. On the Console's OpenTelemetry settings page, look at the **Delivery** column for the destination. It should show **Healthy**, which can take about a minute.
3. In the observability platform, filter on `service.name` = `claude-platform` to find the request's spans.

If the column shows **Failing** instead, hovering over it reveals the last error, which is the starting point for finding the cause.